**Comparing the DataGrail Plugin's Tools by Verb**

The DataGrail plugin for Claude lists 24 tools, the named operations the plugin provides. They range over integrations, cookies and consent, privacy requests and tickets, assessments, inventory and risks. Every name begins with one of five verbs, and sorting by that verb shows how the subjects are distributed.

| Verb | Count | Tools |
|---|---|---|
| fetch | 8 | `fetch_configured_integration_catalog`, `fetch_integration_catalog`, `fetch_integration_errors`, `fetch_available_integrations`, `fetch_my_integrations`, `fetch_privacy_request_integration_stats`, `fetch_cookies`, `fetch_tags` |
| get | 7 | `get_banner_status`, `get_consent_privacy_policies`, `get_consent_updates`, `get_privacy_request_center`, `get_request_policies`, `get_ticket_activity_log`, `get_assessment_context` |
| search | 7 | `search_tickets`, `search_opt_outs`, `search_assessment_templates`, `search_assessments`, `search_inventory`, `search_risks`, `search_processing_activities` |
| add | 1 | `add_system` |
| submit | 1 | `submit_product_feedback` |

All six integration tools start with "fetch," and the other two "fetch" tools concern cookies and tags. Among the "get" tools, three relate to the banner and consent, three to privacy requests and tickets, and one to assessments.

The "search" group splits two ways. Tickets and opt-outs belong with privacy requests, while assessment templates, assessments, inventory, risks and processing activities belong with assessment, inventory and risk work.

Only two names use a verb other than fetch, get or search. One is `add_system`, and the other is `submit_product_feedback`. Together the five groups account for the whole list: 8 + 7 + 7 + 1 + 1 = 24.